"Keep both accounts" and "Use your organization only" are the two options for a person who has a Free, Pro, Max or Ultra Claude account on the same email address as the Team or Enterprise organization they are joining. Keeping both leaves the personal account active, and the account menu switches between it and the organization account. Using the organization only requires choosing "Bring what you can" or "Start fresh," where nothing moves. After either of those, the personal account closes and will be deleted, per Anthropic's data retention practices.